**Case review by in the Workspaces side panel**

**Case review by** is a field in a workspace's side panel on the Claude Console's Workspaces page. It confirms a save of Enterprise Frontier Safeguards (beta) with a customer-owned Google Cloud Storage bucket. Saving turns Anthropic Human Review off, which can take up to 2 hours, and the field reads **My organization** when the save worked. If it reads anything else, open the workspace on the Data retention page and click **Save** again, even with nothing changed. If you can't, or the value stays wrong, contact your Anthropic account team before sending real traffic.